**Pairing session: a first morning with the self-hosted Claude Managed Agents release archive**

**Ines:** I can't find a download for self-hosted Claude Managed Agents.

**Tom:** Access is requested through the Anthropic account team. Our Claude Console organization already has it, so sign in and switch to that organization. Extract the archive and stay in its top directory, because every command of the Kubernetes install runs from there.

**Ines:** Done. What does my laptop need?

**Tom:** `helm`, `kubectl`, `docker buildx`, `openssl`, and the `ant` CLI.

**Ines:** And the cluster? Ours is on Google Kubernetes Engine.

**Tom:** Kubernetes 1.30 or later, plus three things. The Agent Sandbox add-on supplies the Agent Sandbox controller, a GKE Sandbox node pool supplies nodes running gVisor, and Dataplane V2 or Calico enforces NetworkPolicy. On a different kind of cluster we would follow the same steps, with different prerequisites and a few different chart values.

**Ines:** Where do I pull the images from?

**Tom:** You build them. Set three variables first:

```bash
REGISTRY=us-docker.pkg.dev/my-project/cma
TAG=1.2.3
PLATFORM=linux/amd64
```

Those are sample values. Use a registry that the cluster can pull from, and our nodes' architecture for `PLATFORM`.

**Ines:** Can `TAG` be today's date?

**Tom:** No. It is the release's version, the part after the `v` in the archive's name, and both Helm charts expect images with that tag. Now build the server, dispatcher, and sandbox images:

```bash
docker buildx build --platform "$PLATFORM" -f kubernetes/server/Dockerfile -t "$REGISTRY/cma-server-image:$TAG" --push .
docker buildx build --platform "$PLATFORM" -f kubernetes/dispatcher/Dockerfile -t "$REGISTRY/cma-dispatcher:$TAG" --push .
docker buildx build --platform "$PLATFORM" -t "$REGISTRY/cma-sandbox:$TAG" --push kubernetes/sandbox
```

**Ines:** The last command has no `-f` flag.

**Tom:** That's correct as written. It also ends in `kubernetes/sandbox`, while the first two name a Dockerfile and end in `.`.